Of the two Bedrock routes to Claude, one lists image input for direct Messages API calls and nothing for Claude Managed Agents. Any Claude model can be used for those calls, provided that every picture is base64-encoded, stays at or under 5 MB in that encoded form, and travels in a request that respects a lower total size. The route matching this description is Amazon Bedrock (bedrock-runtime); the one named simply Amazon Bedrock also lists vision for Managed Agents.